**Once the tunnel client has connected, can `tunnel-connect` go? And is there anything worth noting down? First time deploying a Claude Enterprise MCP tunnel.**

Leave `tunnel-connect` where it is; it's one of the Secrets you don't delete after deploying the chart. The same applies to `tunnel-ca` (your own CA) or `tunnel-tls` (your own server certificate) for as long as `values.yaml` names that Secret. Installs that use a setup token or your own CA also keep the `mcp-tunnel` Secret.

As for notes, record two values beside `values.yaml`: the chart version and the chart digest that you verified and installed. Every later change to the install needs both, and storing them next to the values file means whoever makes that change can find them.